Sofia, a QA engineer, added a local MCP server (a tool connection for Claude) under **Settings > Developer** in Claude Desktop. She starts an SSH remote session on a staging machine, types her first request, and watches `Setting up your MCP servers on <host>…` for several seconds. Then she reads:

```text
This message went without your MCP servers. If you need them, send it again once they're connected.
```

With Claude Desktop 4.4212.0 or later and the device's OpenSSH client, the first message can wait up to ten seconds for the local servers that the user added there. The notice appears if the engine on the host doesn't get them in time.

Sofia's request needs that server's tools, so she has to resend it. She waits until Claude finishes responding, and sends it again once the servers are connected.